**Conflicting instructions at two levels**

Olga, a data engineer, wrote in her personal instructions that Claude Code should use npm. Her team's repository says to use pnpm. She expected one to replace the other and wants to know which wins.

Neither replaces the other. CLAUDE.md files, the persistent instructions Claude sees every session, all apply when they exist at the personal, project, and organization levels. When their instructions conflict, Claude may follow either one. The fix is to keep them consistent, so Olga should edit her personal CLAUDE.md to drop or align the npm line.

Hooks, the actions that Claude Code runs at lifecycle events, add up in the same way. If Olga has a personal hook and the project defines another, both apply. The exception is that certain settings can disable some hooks.